The `drop_block` measurement call goes to the Claude Messages API over plain HTTP and shows which replayed `thinking` blocks fail the preserved-thinking check, a match between each block and the conversation that produced it. It needs the beta header, the target model, adaptive thinking with an explicit binding behavior, and the whole history with thinking blocks replayed verbatim.

```http
POST /v1/messages
anthropic-beta: thinking-binding-controls-2026-08-01

{"model": "<the target model>", "max_tokens": 4096,
 "thinking": {"type": "adaptive", "block_binding": {"prefix_mismatch_behavior": "drop_block"}},
 "system": ..., "tools": [...],
 "messages": [ ...the full history with thinking blocks replayed verbatim... ]}
```